# Five mistaken beliefs about Resumable Messages

Resumable Messages is a Claude Platform beta (header `resumption-2026-10-08`) in which a stopped response can return a resumption token for continuing the turn. Each belief below is wrong.

**"I can set the server timeout to 5 minutes, or to 90."** The top-level `server_timeout_minutes` field takes an integer between 15 and 60 inclusive, and it requires the beta header. It can only shorten the 60 minutes that the Claude API spends on one request by default.

**"Hitting the timeout means an error."** With the feature enabled, the response has status 200 and `stop_reason: "server_timeout"`. A `timeout_error` appears in just two situations: the request has no new output, or the API is unable to stop it cleanly.

**"The stop lands exactly on my value and needs its own resume logic."** The request sometimes ends sooner than the value. When the response includes a token, the steps used for a `max_tokens` stop apply unchanged.

**"A field that may change is always safe to change."** A resuming request may edit `thinking.block_binding`, yet an edit of that sort can change the blocks that Claude sees. If it does, a token from a server timeout or `max_tokens` stop leads to `resumption_request_changed`.

**"Every Amazon Bedrock entry point supports it."** On `bedrock-runtime`, InvokeModel works with or without streaming, and Converse doesn't. Requests in a batch inference job on `bedrock-mantle` or `bedrock-runtime` neither receive nor send tokens. Message threads are absent from both, regardless of Resumable Messages. The Bedrock beta also excludes AWS GovCloud.